An engineer at an events company already runs a backend for her live polling tool. Now the tool is moving into Zoom meetings, and she wants the server to hold the authoritative state.

For Zoom Apps that have a backend, the Collaborate mode guide in the Zoom plugin for Claude (in Anthropic's knowledge-work-plugins repository) recommends the server relay pattern with Socket.io, where the server is the source of truth. The frontend joins a room named after the meeting UUID, emits changes, and applies incoming ones:

```javascript
const socket = io('https://your-server.com');
const meetingUUID = await zoomSdk.getMeetingUUID();

socket.emit('join-room', { roomId: meetingUUID.meetingUUID });

function updateState(key, value) {
  socket.emit('state-update', { key, value });
}

socket.on('state-update', ({ key, value }) => {
  applyStateChange(key, value);
});
```

The `join-room` event carries the UUID as `roomId`, and `state-update` events carry `{ key, value }` in both directions.